Sandboxes for a school-cafeteria ordering app start empty, so the test runner is missing whenever the Claude Sonnet 5.5 coding agent begins work. The developer wants the agent to get the tests running, but not by changing the machine's system packages.

The verification paragraph recommended for Claude Sonnet 5.5 coding system prompts handles this with one clause:

```text
if all that is missing is the project's declared dependencies, install them with its own package manager and lockfile (for example, npm install or pip install -r requirements.txt), never through sudo or the system package manager, unless told not to.
```

The model installs only what the project declares, using the project's own tooling, such as `npm install` or `pip install -r requirements.txt`. Sudo and the system package manager stay off limits. If the developer tells the model not to install dependencies, it doesn't. When no real check can run as a result, the paragraph has the model say which check it skipped and why.